Priya runs IT for a logistics company and has spent a morning building a spreadsheet of every website her teams might ask Claude to call from Slack. She worries that any host she forgets will fail silently.

With Claude Tag, which is Claude working in Slack channels, she doesn't have to predict the full list. Claude's channel work runs in a sandbox, and Agent Proxy sits at the sandbox's network boundary. When Agent Proxy blocks a request because nothing allows the host, Claude says so in the thread and names the host. Priya can then add that hostname as a domain entry, which allowlists one host with no credential attached, in a bundle that applies to the channel, and retry the request. Managing bundles requires the **Owner** role or the **Claude Tag Admin** permission, under **Claude's access** in **Organization settings > Claude Tag**.